Setting up and removing projects, schedules, event triggers and skills is handled in one Claude Marketplace plugin by the pairs `create_project` and `delete_project`, `create_schedule` and `delete_schedule`, `create_event_trigger` and `delete_event_trigger`, and `create_skill` and `delete_skill`. The same tool list has `create_github_integration` and `delete_integration` for integrations, plus `create_chat` for chats. The plugin is Notra, listed under the tagline "Track AI search visibility".